**Q: What does the config look like for logging Claude Code configuration changes to an audit script?**

Register a command hook on the `ConfigChange` event and leave out the matcher, so it isn't limited to one configuration source:

```json
{
  "hooks": {
    "ConfigChange": [
      {
        "hooks": [
          {
            "type": "command",
            "command": "${CLAUDE_PROJECT_DIR}/.claude/hooks/audit-config-change.sh",
            "args": []
          }
        ]
      }
    ]
  }
}
```

You write `audit-config-change.sh` yourself; as a command hook, it receives the event's JSON on stdin. The resulting log has gaps, because some changes never run `ConfigChange` hooks. Server-managed settings updates are one case, and rules saved with `/permissions` in the same session are another.